The `--redo <section>` form of the cold-start-interview command in Anthropic's law-student plugin re-interviews the student on one part of the practice profile, the configuration file built during setup:

```
/law-student:cold-start-interview --redo <section>
```

Here `<section>` names the part to revisit. As an alternative, the student can edit the config file directly. It is a plain text file located at `~/.claude/plugins/config/claude-for-legal/law-student/CLAUDE.md`.